Marcus is a junior developer asked to test a code-writing prompt for the Claude API. He has spent an afternoon drafting a long first version and still has nothing he can run against test inputs.

The prompt evaluation example in Claude Academy's "Building with the Claude API" course starts much smaller. Its version 1 prompt is a Python f-string, a string template in which `{task}` is replaced by the value of the `task` variable:

```python
prompt = f"""
Please provide a solution to the following task:
{task}
"""
```

The example's goal is clean Python, JSON or regex output for AWS tasks, yet this first version holds only one instruction and a slot for the input. Marcus can begin the same way: place each task description from his test data into the template, run the resulting prompt, and analyze the results.